**From a matching request to a completed task**

A user asks "Roll a d20", and the wording fits the description of an Agent Skill named `roll-dice`. At that point the agent brings the entire body of the skill's `SKILL.md` file, where the instructions are, into its context. It then carries out those instructions, setting the terminal command to 20 sides because the request named a d20. Matching the description and loading the body is known as activation, and performing the adapted instructions afterward is known as execution.